**Limiting which internal addresses the tunnel proxy covers**

Server-side request forgery is a risk to address when you deploy a Claude Enterprise MCP tunnel with Docker Compose. The defense is to name only the tightest IP ranges that include the servers on your routes. If all of those servers have addresses in `10.0.12.0/24`, for instance, that range is a better choice than the broad `10.0.0.0/8` found in the reference config. The setting that holds the ranges is `upstream.allowed_ips`, in the proxy's file `config/mcp-proxy.yaml`.

```yaml
upstream:
  allowed_ips:
    - 10.0.12.0/24
```